**Is programmatic tool calling ZDR or HIPAA eligible?**

Programmatic tool calling is eligible for neither. The feature runs on `/v1/messages` in the Claude API with the `code_execution` tool and is built on code execution containers, whose data is retained for up to 30 days. It is therefore marked "No" for HIPAA readiness and for zero data retention (ZDR), meaning both Legacy ZDR and the beta Enterprise Frontier Safeguards ZDR. A request that succeeds is not proof of coverage.